Following a token leak on a Claude Enterprise MCP tunnel, the engineer hands the Owner a list of expected certificate authorities (CAs), and the Owner reviews each token and matches the list against **Certificates** on the tunnel's page. Something that no Owner recognizes and no cluster or host uses should be revoked, except where the unrecorded-CA allowance blocks it. Such an item is classed as unknown, and finding one always leads to the compromised MCP tunnel response.